**Briefing: the CoSens plugin for Claude**

CoSens is a plugin in the Claude marketplace. Its listing gives it the description "CoSens Memory and RSI" and names three uses: recalling and saving durable context, uploading documents, and reusing Recipes learned from completed work.

The plugin bundles three kinds of components.

*One connector.* It is named Cosens, and the address it connects to is rsi.cosens.ai.

*Four skills.* Each skill is a set of directions for Claude covering one kind of job, and their names are document, recall, remember and workflow.

*Five hooks.* A hook is tied to a particular event in a Claude session and runs at that event. The CoSens listing pairs each hook with its trigger:

| Hook | When it runs |
|---|---|
| PreCompact | Before a conversation is compacted |
| PreToolUse | Before a tool call |
| SessionStart | When a session starts |
| Stop | When Claude finishes responding |
| UserPromptSubmit | When a prompt is submitted |

The two hooks whose names begin with "Pre" both run ahead of an action, a compaction in one case and a tool call in the other. The remaining three mark the opening of a session, the submission of a prompt and the end of Claude's response.

In total, the CoSens listing shows ten included items: a single connector, four skills and five hooks.